**`export PATH="$PATH:$(go env GOPATH)/bin"`**

This line appends Go's binary directory to your `PATH`. It matters after installing `ant`, the CLI for the Claude API, with `go install` (Go 1.26.11 or later), because that command places the binary in `$(go env GOPATH)/bin`.

```bash
go install github.com/anthropics/anthropic-cli/v2/cmd/ant@latest
export PATH="$PATH:$(go env GOPATH)/bin"
```

Run the second command only when the directory is missing from `PATH`. If it is already listed there, no change is needed.